Returning a user interface directly within a tool result is convenient for someone building a Model Context Protocol (MCP) server, but it leaves gaps in performance optimization and makes the UI harder to review. For those two reasons the authors of MCP Apps postponed the idea in SEP-1865 (created 2025-11-21, Final status, not updated for later protocol changes). The approach is called embedded resources, and MCP-UI, the community project for MCP interfaces, was using it at that time. It was deferred in favor of `ui://` resources declared in advance.